**How do tenants, organizations and users fit together in Claude for Government?**

*I've just been handed admin duties for Claude for Government and people keep saying "tenant" and "organization" as if they were different things. Are they?*

They are different levels. The tenant is your agency's whole deployment of Claude for Government. Inside it sit one or more organizations, and each organization holds its users, its seats, and its settings. Responsibility follows the same split: tenant administrators manage the tenant, while owners manage their own organization. An agency with an Operations Bureau and a Research Office, for example, could run both as organizations in one tenant, each managed by its owners, with tenant administrators looking after the tenant that contains them.